**Signing requests for an API behind an MCP server**

When an API requires signed requests, a Claude Code plugin can compute an HMAC signature in a shell script. The current time is captured, passed through `openssl dgst` with the secret key, and trimmed with `cut` to the second field:

```bash
TIMESTAMP=$(date -Iseconds)
SIGNATURE=$(echo -n "$TIMESTAMP" | openssl dgst -sha256 -hmac "$SECRET_KEY" | cut -d' ' -f2)
```

The output is a JSON object holding `X-Timestamp`, `X-Signature` and `X-API-Key`. Plugin-dev's authentication reference for MCP (Model Context Protocol) servers names this example `generate-hmac.sh`.